Why does an export of Cowork activity at a comic-book publisher contain only some of the week's work? The developer queried one set of Compliance API endpoints and assumed that one product meant one place to look.

Where the session ran decides where it appears. When an editor uses Cowork on their own machine while signed in with a Claude Enterprise account, that is a local session, returned by the local session endpoints. When Cowork runs in the cloud, that is a remote session, returned by the remote session endpoints. A full Cowork export therefore queries both, using a Compliance Access Key with `read:compliance_user_data`.

The remote side brings in more than Cowork. It also returns Claude Tag sessions started in Slack and sessions in the new projects experience, both covered in beta.